Claude Haiku 5.5 and Claude Haiku 4.5 carry tool use system prompts of different sizes. The Claude API includes this prompt automatically when a request provides at least one tool. On Haiku 5.5 it is 286 tokens when `tool_choice` is `auto` or `none` and 406 tokens when it is `any` or `tool`. On Haiku 4.5 the matching counts are 496 tokens and 588 tokens.